Before writing any code, a database designer at an architecture firm needed to know which columns to create for a table mirroring the firm's Claude Tag Bundles.

He worked from the example response of List Bundles, the beta Claude API endpoint `GET /v1/organizations/claude_tag/bundles`. Each Bundle in its `data` array looks like this, with placeholder values in the text fields:

```json
{
  "id": "id",
  "created_at": "2019-12-27T18:11:19.117Z",
  "description": "description",
  "display_name": "display_name",
  "instructions": "instructions",
  "type": "bundle",
  "updated_at": "2019-12-27T18:11:19.117Z"
}
```

That example shows seven fields: `id`, `created_at`, `description`, `display_name`, `instructions`, `type` and `updated_at`. The `type` field has the value `"bundle"`. Both timestamps are written in the form `2019-12-27T18:11:19.117Z`, so he gave `created_at` and `updated_at` timestamp columns and stored the other five as text.